**`MissingRequiredClientCapabilityError`**

`MissingRequiredClientCapabilityError`, code `-32021`, is the error a Model Context Protocol (MCP) server returns when it needs a capability that the request's `clientCapabilities` did not declare. Elicitation is one example of such a capability. The error names the missing capabilities. Client capabilities are declared on every request in the `_meta` field `io.modelcontextprotocol/clientCapabilities`, which MCP version `2026-07-28` requires.